Many subagents (workers that Claude spawns) can run together in Claude Code without tying up the conversation. Claude turns the user's description of the task into a JavaScript script, and a runtime carries that script out in the background, so the session keeps responding while the agents work. That script is called a dynamic workflow. Every paid plan includes the feature, though Pro users first enable it in `/config`, and it also works with Anthropic API access, Amazon Bedrock, Google Cloud's Agent Platform and Microsoft Foundry.